`stop_reason` and `status` both appear on a `results.jsonl` row in the `/claude-api build-eval` workflow, next to `prompt_id`, the full `prompt` text, `tags` and `grade`. The `status` is `ok` or `truncated`, and the second value applies when the Claude app's response hit `max_tokens`. The report treats a `truncated` row in two ways: it counts the row, and it leaves the row out of the means. A clipped answer is thus never scored as a wrong one.